**Session tool runner (Anthropic SDK, Claude Managed Agents)**

The session tool runner is an Anthropic SDK helper for Claude Managed Agents. It lists and streams a session's events, runs custom tools, and sends their results by calling `sessions.events.send`. The application uses that same call to deliver the user's message to the session. An OpenTelemetry trace of one chat request that uses a custom tool therefore shows two `anthropic.sessions.events.send` requests: one for the message and one for the tool result.